On Claude Fable 5.2 and Claude Mythos 5.2, adaptive thinking is always on, as it is on Claude Fable 5.1. With adaptive thinking, the model determines when to think and how much, and the effort parameter controls how deeply. Two `thinking` settings are rejected with a 400 error on both models:

```text
thinking: {type: "disabled"}
thinking: {type: "enabled", budget_tokens: N}
```

The first would turn thinking off, and the second is manual extended thinking.